An automation specialist wants later steps in her GitHub Actions workflow to act on specific fields from Claude's answer. Digging those fields out of the full run record feels fragile, and she asks whether there is a more direct route.

The README of the Claude Code Base Action (`anthropics/claude-code-base-action`) recommends one for typed automation output. She should pass `--json-schema` in the `claude_args` input and read `steps.<id>.outputs.structured_output`, instead of parsing the full execution log.

The `claude_args` input forwards arguments directly to the Claude CLI. When `--json-schema` is among them, the `structured_output` output is a JSON string containing the structured output fields. The `<id>` placeholder stands for the id of the step that runs the action, so a step with `id: code-review` is read as follows:

```yaml
${{ steps.code-review.outputs.structured_output }}
```